If a Claude API call relies on a beta header, it cannot be reproduced inside Apple's Foundation Models framework. Apple's provider protocol gives the header no representation, and features without one are unavailable on this route. The Swift package involved, Claude for Foundation Models (currently beta), names beta headers among the things it does not support. For direct access to the Messages API in another language, developers turn to Anthropic's client SDKs.